**Tracing an OAuth sign-in to an MCP server step by step**

When a sign-in misbehaves in `mcpdo`, the experimental MCP Inspector connection client, each OAuth step can be written to stderr as `[oauth]` trace lines, the format the Inspector CLI uses, with secrets, codes and tokens redacted. Scripts and agents should expect the command to block, TTY or not, because the sign-in moves to the foreground and precedes the daemon's dial. Token refreshes performed afterwards by the daemon are not traced. The flag that enables this is `--oauth-debug`:

```bash
mcpdo connect my-server --oauth-debug
```